**Should my ID token verifier for signing in with Claude allow every algorithm that discovery advertises?**

Don't copy the whole list. With signing in with Claude (a beta feature), the discovery field `id_token_signing_alg_values_supported` contains both `ES256` and `RS256`, but that describes the service as a whole. Each individual app uses just one of the two. An app's ID tokens are signed with `ES256` unless you switch the app to `RS256` in the Claude Console. Have your verifier accept only the algorithm that your app is set to; the exception is the period during a switch from one algorithm to the other.